Anneke is a blind accessibility engineer who works in the terminal with speech output. In Claude Code, decorative borders and animated elements get in the way of the text she needs to hear.

Claude Code has a screen-reader mode for this, controlled by the Boolean setting `axScreenReader`. The key is unset by default, which leaves the mode off. Anneke turns it on in her user settings, `~/.claude/settings.json`:

```json
{
  "axScreenReader": true
}
```

Output then renders as flat text, with no decorative borders and no animations. Two details affect what she gets. Screen-reader mode uses the classic renderer, so the `tui` setting does nothing while the mode is active. Background sessions that she attaches to are an exception and still render fullscreen.